**I'm new to MCP and inherited a server that uses sampling. The model called two tools, so how do I send both outputs back?**

Use one user message whose `content` is an array of `tool_result` blocks, each carrying its own `toolUseId`:

```json
{
  "role": "user",
  "content": [
    {
      "type": "tool_result",
      "toolUseId": "call_123",
      "content": [{ "type": "text", "text": "Result 1" }]
    },
    {
      "type": "tool_result",
      "toolUseId": "call_456",
      "content": [{ "type": "text", "text": "Result 2" }]
    }
  ]
}
```

Don't add an introduction. Placing `{"type": "text", "text": "Here are the results:"}` beside a `tool_result` block in that array makes the message invalid.

Model Context Protocol sampling, where servers request LLM generations via the client, is deprecated as of protocol version `2026-07-28`. Existing implementations like yours SHOULD migrate to integrating directly with LLM provider APIs, and new ones SHOULD NOT adopt it.